Re-reading earlier turns in Claude Code's screen reader mode normally relies on the terminal's scrollback, where the mode leaves its plain, linear text. One situation takes that away: the display moves to the terminal's alternate screen, where native scrollback doesn't exist. Attached sessions behave this way in general, and screen reader mode makes no adjustment for it. The trigger is attaching to a background session, whether from agent view or by running `claude attach`.